A staff engineer at an event ticketing company is assembling a reading list for the team that writes prompts for its seat-upgrade assistant, which runs on Claude. She wants one shelf for advice tied to Claude and another for skills that reach beyond it, and her bookmarks currently jumble the two.

Anthropic's material divides along the same line. Claude-specific prompting techniques are documented in "Prompting best practices" at https://platform.claude.com/docs/en/build-with-claude/prompt-engineering/claude-prompting-best-practices, the living reference that spans clarity, examples, XML structuring, role prompting, thinking, and prompt chaining. General prompt engineering craft beyond Claude-specific techniques is the subject of the blog post on best practices for prompt engineering at https://claude.com/blog/best-practices-for-prompt-engineering. The names are similar, so her list should label each link. The Claude reference goes first, since it is the recommended starting point, and the blog post follows for the broader craft.